**A conversation about unreadable advice**

*Two engineers discuss a Claude Managed Agents (beta) agent whose primary thread consults an advisor model mid-turn.*

**Ines:** I wanted our dashboard to print what the advisor says. All I get in the message content is `[{"type": "redacted"}]`. Is the consultation failing?

**Tomas:** Which advisor did you configure?

**Ines:** `claude-opus-5-6`. Claude Opus 5.6 is the default choice, so I took it.

**Tomas:** Then it is working. Claude Opus 5.6 is a redacted advisor. Your agent reads the advice on the server, and your client sees only that placeholder.

**Ines:** So I swap in a plaintext advisor, one whose text the client can read. `claude-opus-4-8` is one.

**Tomas:** That depends on the agent's own model. `claude-opus-4-8` is a valid advisor only when the agent runs on `claude-opus-4-8` or below.

**Ines:** Ours is on `claude-sonnet-5-6`.

**Tomas:** That rules it out. Claude Sonnet 5.5 and later can pair only with redacted advisors. The same holds for Claude Opus 5 and later, Claude Fable 5.2, Claude Mythos 5.2, Claude Fable 5.1 and Claude Mythos 5.1. Client-readable advice isn't available for any of them.

**Ines:** We were going to try Claude Mythos 5.2 next quarter. Same placeholder, same config?

**Tomas:** Redacted advice, yes, but the config changes. An agent on Claude Mythos 5.2 or Claude Fable 5.2 takes only `claude-fable-5-2` or `claude-mythos-5-2` as its advisor, so you set the advisor's `model` to one of those when you move.

**Ines:** Then the dashboard shows that a consultation happened and leaves out the text.